Access Transparency is part of the preliminary review for some Enterprise Frontier Safeguards (EFS) setups. If a workspace already linked to a customer's user profile carries traffic, the platform reads when and where Access Transparency turns on before enabling EFS there. This comes on top of the review that applies to every such workspace, which covers what turning on EFS changes. Both belong to the first step, ahead of attaching the bucket.